`Unable to connect to Anthropic services` can appear at the first start of the Claude Code command-line tool on a Claude for Government device, before any sign-in screen. Its likely meaning is that the two sign-in keys of the managed settings, `forceLoginMethod` and `forceLoginGatewayUrl`, did not reach Claude Code from a system-level location. Check the location for the operating system, such as `/Library/Application Support/ClaudeCode/managed-settings.json` on macOS, then start Claude Code again. In Claude for Government, Claude Code is in early access.